**Q: My generated Word file came out in a European paper size, and I need US Letter. I'll also want a sideways page later. What do I set in docx-js?**

The `docx` npm library (docx-js) defaults to A4, a gotcha that Anthropic's docx skill warns about. US Letter has to be requested explicitly:

```js
page: { size: { width: 12240, height: 15840 } }
```

Those numbers are DXA units, where 1440 equals one inch, so this is 8.5 by 11 inches. For landscape, keep passing the portrait dimensions and add the orientation setting:

```js
orientation: PageOrientation.LANDSCAPE
```

Don't swap the two numbers yourself, because docx-js swaps width and height internally.